Five columns, headed variable, value, assertion, span and status, organize the results when values pulled from a clinical note are shown to a reviewer. Every variable in the extraction schema gets exactly one row, and the rows appear in the same order as the schema. This layout is the review table that Claude renders in Step 4 of clinical-note-extract, the clinical note extraction skill in the healthcare plugin of Anthropic's GitHub repository anthropics/healthcare.